**Glossary: Terms from Anthropic's February 17, 2026 Web Search Announcement**

**Code execution.** A Claude Platform tool that supplies a sandbox. Agents run code in it during a conversation to perform calculations, analyze data or filter context.

**DeepsearchQA.** A benchmark of research queries, each with many correct answers that all have to be found by web search. It checks whether an agent can systematically plan and execute multi-step searches without overlooking an answer.

**Dynamic filtering.** The behavior of Anthropic's new web search and web fetch tools, on by default with Claude Sonnet 4.6 and Opus 4.6 on the Claude API, in which code is written and executed automatically to post-process query results. Only relevant material is loaded into context.

**F1 score.** The measure used for DeepsearchQA. By balancing precision and recall, it captures the accuracy of the answers returned together with the completeness of the search.

**Memory.** A tool that saves and retrieves information from one conversation to another through a persistent file directory, which lets agents retain context without holding everything in the context window.

**Programmatic tool calling.** The execution of complex multi-tool workflows in code. Intermediate results are kept out of the context window.

**Tool search.** A means of discovering tools dynamically from large libraries without loading all of their definitions into the context window.

**Tool use examples.** Sample tool calls that a developer provides directly in tool definitions, to demonstrate usage patterns and reduce parameter errors.